A developer at an events agency is setting up a fresh C++ project for Zoom meetings on Windows and wants to know what goes at the top of the file and what goes at the end. The authentication example in the Zoom plugin, part of Anthropic's knowledge-work-plugins repository, includes `windows.h`, `zoom_sdk.h` and `auth_service_interface.h` alongside standard library headers, and uses the `ZOOM_SDK_NAMESPACE` namespace:

```cpp
#include <windows.h>
#include <zoom_sdk.h>
#include <auth_service_interface.h>

using namespace ZOOM_SDK_NAMESPACE;
```

At the end of `main`, the example cleans up in two steps. It calls `DestroyAuthService` on the auth service, the `IAuthService` pointer stored in `g_authService`, if that pointer is set. It then calls `CleanUPSDK()`, spelled with a capital UP:

```cpp
if (g_authService) {
    DestroyAuthService(g_authService);
}
CleanUPSDK();
```

The auth service is destroyed first and the SDK is cleaned up second.